**`DISABLE_AUTO_COMPACT` and idle compaction**

`DISABLE_AUTO_COMPACT` is an environment variable that acts as a per-session override in Claude Code. It turns off auto-compaction, and it turns off idle compaction along with it. Idle compaction is the feature that summarizes a long conversation you've stepped away from, normally controlled by the `idleCompaction` setting. The variable doesn't separate the two kinds of compaction, so setting it disables both for that session.